When Claude changes a file by running a shell command in Claude Code, that change is missing from the per-turn views of `/diff`. Those views, offered by both the diff panel and the diff dialog after Claude has edited files, are built from Claude's file edits, with git playing no part in them. To see the result of the shell command, switch to the working-tree view, which is labeled `Current`.